**`cache_read_input_tokens` stuck at zero**

`cache_read_input_tokens` is the Claude API usage field that counts tokens served from the prompt cache. When it remains zero over repeated requests whose prefix looks identical, a silent invalidator is at work, meaning something changes the prefix unnoticed. Typical causes in TypeScript code are `Date.now()` or a UUID in the system prompt, non-deterministic key ordering, and a tool set that varies between requests.